A browser-testing agent built on Claude Sonnet 5.5 makes forty tool calls per run. Its developer wants the model to keep the test plan in mind, so he plans to repeat a short reminder after each and every tool output.

The Claude API has two append-only ways to send a per-turn reminder that keep preserved thinking intact, meaning they leave the history before each replayed `thinking` block unchanged. One is a turn-scoped system message with `clear_at: "next_user_message"` (beta), appended after the tool results. The other, for use without the beta, is a text block placed after the `tool_result` blocks. In both cases earlier copies stay in place.

On Claude Sonnet 5.5, neither form should be sent after every tool result. Swapping one form for the other does not get around that, so the plan of forty repeats should be dropped.